A product manager testing AI systems for a customer chat tool finds that the replies sound stiff and scripted. He wants to know what led another support company to its choice.

Gradient Labs, which builds AI customer support for financial institutions, evaluated multiple AI models and then chose Claude to power the majority of its platform. In Anthropic's case study, Dimitri Masin of Gradient Labs pointed to "Claude's ability to generate more natural, human-like, and authentic responses compared to other models." That quality made Claude the company's primary choice for three jobs: response formulation (writing the reply), intent classification (working out what the customer wants), and reasoning over the company's knowledge graph, its connected store of knowledge. The comparison with other models is Masin's own assessment from Gradient Labs' evaluation.